A claim chart is the table that maps each element of a patent claim against earlier inventions or products. Anthropic's case study of Solve Intelligence, a company that builds AI for patent work, says that a single chart built by hand took days of reading, citing and formatting. With Claude working inside Solve Intelligence, a strong first pass now takes minutes.